A climbing gym's training-plan generator used to grab the first item of each reply and text it to members. Once the app ran on Claude Opus 5.6, where thinking is always on, that shortcut stopped being dependable. A Claude API response with thinking holds more than one kind of block in `response.content`, and each kind stores its content under a different attribute. Python code should look at `block.type` and branch: a `"thinking"` block is read through `block.thinking`, and a `"text"` block through `block.text`.

```python
for block in response.content:
    if block.type == "thinking":
        print(f"Coach log: {block.thinking}")
    elif block.type == "text":
        print(f"Send to member: {block.text}")
```

The member's plan comes from the text blocks. For the coach log to contain anything on Claude Opus 5.6, the request needs `thinking={"type": "adaptive", "display": "summarized"}`, because display is omitted by default.